# Worked example: inspecting a telemetry destination on Claude Platform on AWS

An engineer on Claude Platform on AWS wants to see how the organization's telemetry destinations are set up. She calls List Telemetry Destinations, signing the request with SigV4 and adding the workspace header:

```bash
curl https://aws-external-anthropic.$AWS_REGION.api.aws/v1/organizations/telemetry_destinations \
    -H 'anthropic-version: 2026-10-21' \
    --aws-sigv4 "aws:amz:$AWS_REGION:aws-external-anthropic" \
    --user "$AWS_ACCESS_KEY_ID:$AWS_SECRET_ACCESS_KEY" \
    -H "x-amz-security-token: $AWS_SESSION_TOKEN" \
    -H "anthropic-workspace-id: $ANTHROPIC_AWS_WORKSPACE_ID"
```

The endpoint's example response shows the shape of one destination, with placeholder values:

```json
{
  "id": "id",
  "created_at": "2019-12-27T18:11:19.117Z",
  "delivery_health": {
    "traces": {
      "last_error": "last_error",
      "last_error_at": "2019-12-27T18:11:19.117Z",
      "last_success_at": "2019-12-27T18:11:19.117Z"
    }
  },
  "display_name": "display_name",
  "endpoint_url": "endpoint_url",
  "header_names": ["string"],
  "state": {"type": "enabled"},
  "traces": {
    "content_mode": "metadata_only",
    "enabled": true,
    "endpoint_url": "endpoint_url",
    "max_content_bytes": 0
  },
  "type": "telemetry_destination",
  "updated_at": "2019-12-27T18:11:19.117Z",
  "workspaces": {"type": "all"}
}
```

She identifies the destination by `id` and `display_name`, then reads `state` (here `enabled`) and `workspaces` (here `all`). The `header_names` field is an array of strings, and `created_at` and `updated_at` are timestamps.

The word "traces" occurs at two places. The top-level `traces` object holds `content_mode` (`"metadata_only"` in this example), `enabled`, `endpoint_url` and `max_content_bytes`. The nested `delivery_health.traces` object holds `last_error`, `last_error_at` and `last_success_at`.

Her next step is to add the `workspace_ids[]` filter for one team's workspace. She keeps reading `state` on every result, because that filter can return destinations in either state, not only `enabled` ones.